**New to this. My Claude classifier eval scores precision, recall and specificity. Is writing them into the results file enough, or must I register them somewhere?**

You need both halves, and they have to match. In the `/claude-api build-eval` layout, first declare the metric ids and their labels under `metrics` in `.claude/hillclimb/<flow>/_state.json`. That declaration tells the report which columns to draw. Second, have the runner write `grade` on each `results.jsonl` row as a dict keyed by those same ids:

```json
"grade": {"precision": 1.0, "recall": 1.0, "specificity": 0.0}
```

Populate every declared id on every case, not just the metric that seems most relevant to that case. The declaration supplies the columns, and the `grade` dict supplies the per-case values that go in them.